A systems administrator who relies on a screen reader opens one of her background sessions from agent view in Claude Code. After checking its progress she wants to leave, but she isn't sure which key gets her out.

Attaching to a background session, whether from agent view or with `claude attach`, puts the terminal into its alternate screen, a display with no native scrollback. That happens even in Claude Code's screen reader mode, which otherwise prints scrolling plain text.

Two keys lead back out, and the right one depends on where the focus is:

- On an empty prompt, press Left Arrow.
- If a dialog has focus, press Ctrl+Z.

The Left Arrow route applies to an empty prompt, so if she has typed something there she clears it first. `Ctrl+U` deletes to the start of the line, and screen reader mode announces the deleted text.